A backend developer wrote a small script that supplies AWS credentials, saved it in her repository on a Linux server, and pointed her AWS profile's `credential_process` setting at it. She opens that repository over SSH from Claude Desktop (7.37095.0 or later), and Claude Code signs in to Amazon Bedrock with the server's profile.

The repository is a poor home for the script, because Claude Code runs the `credential_process` program outside the sandbox. The safest place is one that she, the user, can't write to.

At the least, the program belongs where no other user can change it. It should also sit outside the folder that the session was opened in, outside every folder in `allowedWorkspaceFolders`, and outside the other places where the sandbox lets commands write.